**Claude says it has no GitHub access or can't find a repository in Slack**

When Claude Tag reports in a Slack channel that a repository can't be found or GitHub is out of reach, one of three things is behind it. The channel may never have been granted the repository, the thread may be stale, or the GitHub App installation may not cover that repository. It makes no difference whether GitHub never worked there or worked and later broke: the same ordered checks apply. Look at the repository grant first, a fresh thread second, and the GitHub App installation last.